Checking on an optimization loop every twenty minutes defeats the point of letting it run. For eval hill-climbing on a Claude-powered app, the trust to step away is built up front. The owner sees which files and knobs are in play ("will change") and which are off limits ("won't touch"), chooses who applies each round's change, and reads a brief description of the approach. No file is touched until the owner clearly agrees. This plan is produced by default, without the owner having to request it.